**Containers behind programmatic tool calling**

A container is the sandbox where Claude's code runs, and programmatic tool calling on the Claude API uses the same containers as the code execution tool (version `code_execution_20260120` or later is required). Each request gets a new container unless it reuses an existing one. The response reports the container in its `container` field, which holds an `id` and an `expires_at` timestamp. That timestamp is a rolling value and does not show the container's 30-day limit.

```json
"container": {
  "id": "container_xyz789",
  "expires_at": "2026-01-20T14:30:00Z"
}
```